**Do I need to write a relay that forwards calls from my Claude Managed Agents agent to an MCP server? I'd rather not maintain one.**

No relay is needed. Capabilities exposed by a connected MCP server reach the agent as MCP tools, and you grant them with `mcp_toolset`. Anthropic's orchestration layer runs those tools, so your application is not the one executing the calls.

Access through `mcp_toolset` is granted per server, which means you decide server by server what the agent gets. Handling calls in your own code is the pattern for a different tool type, custom tools, where the agent emits `agent.custom_tool_use` and your application checks `evaluated_permission`, runs an allowed call and answers with `user.custom_tool_result`.